**Q: What scope does Access Transparency get from a CMEK attachment on Claude Enterprise versus Claude Platform?**

Access Transparency records views of your covered content by Anthropic staff, and attaching a customer-managed encryption key (CMEK) can turn it on. Use the first case below that fits your organization:

1. **You offer Enterprise Frontier Safeguards to your customers** (the organization carrying their traffic): it turns on one workspace at a time. The key doesn't enable it for the whole organization.
2. **Claude Platform, Claude Platform on AWS, or Claude Models on Google Cloud (Anthropic managed):** it turns on only for the workspace that you attach the key to.
3. **Claude Enterprise:** it turns on for your whole organization, but it doesn't cover content in claude.ai.

Order matters, because an organization matching case 1 follows case 1.